**Q: Do all the agents on a human-agent team do the same job, or are they split up somehow?**

They are split up by role. Lesson 2 of Anthropic's June 24, 2026 article "Building effective human-agent teams" is that every human and agent gets a defined role with the right tools for the job. The team as a whole shares one roster, one set of artifacts and one working space. Agents, however, have their own credentials, skills and tool access, and different agents hold different roles. In Anthropic's example, one agent might own a project's data analysis, another holds and enforces the design standard, and a third runs research synthesis.